An id that a session has seen is not thereby owned by the authenticated principal, nor is it ready for the next action. In the reference shopping and merchant agents of anthropics/commerce-agents, ownership of an order, ticket or listing, and completion of the step that a call relies on, are for the backend to verify against its store. This limit on provenance is rule 11 of the commerce-builder plugin's `commerce-trust-safety` skill.